**Q: I use git worktrees a lot. Does `/clean_gone` cope with stale branches that still have a worktree attached?**

It does. `/clean_gone`, one of the commands in Anthropic's Commit Commands Plugin for Claude Code, handles both regular branches and worktree branches. Its job is to clean up local branches that have been deleted from the remote repository, which show a [gone] status.

```bash
/clean_gone
```

The command first lists all local branches to find those marked [gone]. It then identifies any worktrees associated with those branches and removes them before deleting the branches themselves. Every branch marked [gone] is deleted. At the end it reports what was removed, and if nothing qualified, it tells you that no cleanup was needed.